Finding out when the server certificate expires on a Helm-installed Claude Enterprise MCP tunnel means reading it from the cluster, as part of checking renewal under the setup token or your own CA option. Pipe the certificate from the install's secret through `base64 -d` into `openssl x509`, shown here for the install name `mcp-tunnel`:

```bash
kubectl -n mcp-tunnel get secret mcp-tunnel -o jsonpath='{.data.tls\.crt}' | base64 -d |
  openssl x509 -noout -enddate
```